**Q: My understanding is that Spring.new liked Claude partly because it handled tool calls well, and not only code writing. Correct?**

That is correct. Anthropic's customer story says that for Spring.new, a platform that turns natural language prompts into business applications, Claude consistently delivered functional code for complex, multi-step development tasks and also executed tool calls accurately. This was one of three reasons the company chose Claude on Google Cloud's Vertex AI after evaluating multiple AI models. CEO Amitay Gilboa said, "With Claude it was about the alignment of the model to the user input and the stability we have with building code and executing tool calls." The story does not specify which Claude model version this describes.